The wrap-up allowance lets Claude keep working briefly in Claude Code to reach a stopping point when you hit your claude.ai plan's 5-hour usage limit partway through a task. That work counts toward your weekly limit. While it is in use, a line under the prompt starts like this:

```text
Usage limit reached · wrapping up · limit resets 3:45pm · clau.de/wrap-up
```

After the allowance ends, run `/usage-credits` at the Claude Code prompt or wait for the reset. The Help Center article "Claude Code Wrap-Up Allowance" covers who is eligible and how often it applies.